**Q: How does the Adspirer plugin get access to my ad accounts?**

Adspirer Ads Agent, the cross-platform ad management plugin in the Claude marketplace, connects to your advertising accounts via OAuth 2.1 authentication. The connection runs through your Adspirer account, so that account is the link between the plugin and the ad platforms. The platforms it supports are Google Ads, Meta Ads, TikTok Ads and LinkedIn Ads. After a platform is connected, you can, for example, pull its performance metrics with the plugin's `/campaign-performance` command.